"Scaling agentic coding across your organization" is an Anthropic guide whose fourth chapter, "Measuring ROI", deals with return on investment. The chapter opens by setting a condition on pilots: they have impact only if they drive value and highlight the art of the possible. It then states that for most engineering leaders, "how do we measure ROI?" remains the top question to answer when it comes to driving wider adoption of agentic coding.